**Questions and answers on combining multi-agent coordination patterns**

*Must a system use only one pattern?*
No. Anthropic's April 10, 2026 post on multi-agent coordination patterns, written by Cara Phillips, says production systems often combine them. Generator-verifier, orchestrator-subagent, agent teams, message bus and shared state are presented as building blocks that do not exclude one another.

*What are the first three patterns suited to?*
The post's summary table assigns Generator-Verifier to output where quality is critical and the evaluation criteria are explicit. Orchestrator-Subagent goes with a clear task decomposition and bounded subtasks. Agent Teams fits a parallel workload made of independent, long-running subtasks.

*Which combinations does Anthropic describe?*
There are two. In the first, orchestrator-subagent manages the overall workflow while shared state, a persistent store that agents read and write directly, is used for a collaboration-heavy subtask. In the second, a message bus, where agents publish and subscribe to events, does the event routing, and each event type is handled by agent team-style workers.

*What kind of work favors shared state over a message bus?*
Shared state is the advised choice when agents build on findings that accumulate over time. The post illustrates this with a research synthesis system in which separate agents cover academic literature, industry reports, patent filings and news coverage. Knowledge is gathered continuously. Each agent returns to the store repeatedly, reads what the others have found and changes its investigation accordingly. For instance, the academic literature agent might discover a key researcher whose company the industry agent should then examine more closely.